A background agent that should wake up when a payment arrives, a calendar changes, a message comes in, code is pushed or an incident opens needs a trigger that works with no user present. It may also want only part of a large stream, for example "email from this sender" or "P1 incidents for service X", selected through subscription arguments. Upstream reactions, unattended agents and filtered streams are all good fits for the MCP Events extension, which is in Beta.